**Case study (illustrative): an auditor pass over a search-tool eval**

A developer built several hundred cases to test whether an agent on the Claude API could find facts with a search tool. Scores were high, but the set was too large to read, so the developer approved a per-case audit: one isolated model call for each case, costing roughly one cheap-model call apiece.

The audit prompt opened with "You are auditing a single case from an evaluation suite". It supplied the case's prompt, the reference answer and the grader's pass/fail behaviour, and it carried the instruction "Be conservative - only flag when reasonably confident."

One returned verdict, with `flags` shortened to two entries:

```json
{"case_id": "search-112",
 "flags": {
   "ambiguous": {"flagged": false, "reason": ""},
   "answerable_from_memory": {"flagged": true, "reason": "Asks for a famous company's founding year."}
 },
 "overall": "review"}
```

The `overall` field takes one of `"ok"`, `"review"` or `"broken"`. After the developer clustered the verdicts by flag type, `answerable_from_memory` stood out as the top issue and went into the report with example case IDs.

The cause was the choice of subjects. Cases about real, named entities may be answered from parametric memory (what the model already knows) with no search at all. Because the goal was to show that the agent could do the retrieval work, the developer swapped in obscure and synthetic subjects.

Memory is one of three shortcuts past the intended work, so the developer also checked the other two: annotation artifacts, meaning surface patterns such as question length, keywords or option order, and label leakage, where the expected answer or a near-paraphrase is visible to the model.